**The Checks tab in xlsx-author**

The xlsx-author skill, from the earnings-reviewer plugin in Anthropic's financial-services repository, requires balance checks in the workbooks it has Claude write. They go on a Checks tab that ties the model out and surfaces each result as TRUE or FALSE. Two examples are given, followed by "etc.": the balance sheet balances ("BS balances") and cash flow ties to cash ("CF ties to cash").